**Q: What happens to an org-approval connector tool when nobody is around to click approve, like in a `-p` script?**

Claude Code refuses the call. If your organization has set a claude.ai connector tool to `ask`, meaning each call needs approval, a `-p` run with nothing to answer the prompt gets a denial instead. The `dontAsk` permission mode produces the same denial.

Cloud scheduled tasks have their own behavior: a task can go ahead without that tool rather than sit waiting for someone to approve it. In the Claude desktop app's local and SSH sessions, the `ask` setting doesn't reach Claude Code at all, so ordinary permission rules decide there.